The `already_registered` check can fail on the Admin API's attach request for Amazon S3 External Storage, a bucket registered as customer-owned storage for Enterprise Frontier Safeguards (beta), as well as at activation. For `safeguards_storage`, use the activation fix: if another organization has used the AWS account, confirm you deployed the setup file for this bucket and retry, and if that fails or doesn't apply, register a new bucket name with its own key and roles. For `transcripts_storage`, contact your Anthropic account team. With fixed role names, the failure at attach can also mean another organization has used this AWS account.